**Two token sections in `claude plugin details`: what's the difference?**

*Claude Code prints both `Projected token cost` and `Per-component (rounded)` for one plugin, but for another plugin the second section is missing. Bug?*

That's expected behavior. `Projected token cost` shows the always-on tokens, which are the tokens the plugin adds to every session. `Per-component (rounded)` breaks the cost down, giving two estimates, always-on and on-invoke, for each skill, agent, and command in the plugin.

Claude Code omits `Per-component (rounded)` when the plugin has no skills, agents, or commands, which explains your second plugin. Read `Projected token cost` for what the whole plugin adds to each session, and read the per-component section to compare individual skills, agents, and commands.